**Q: Could someone show me a full example of a Claude Code subagent file that preloads skills? I want a frontend reviewer.**

Preloading is configured in the YAML frontmatter of the agent's markdown file in `.claude/agents`:

```yaml
---
name: frontend-security-accessibility-reviewer
description: "Use this agent when you need to review frontend code for accessibility..."
tools: Bash, Glob, Grep, Read, WebFetch, WebSearch, Skill
model: sonnet
color: blue
skills: accessibility-audit, performance-check
---
```

The `skills` line lists what to load, so delegating to this subagent gives it both `accessibility-audit` and `performance-check`, applied to every review. Make sure those skills exist in `.claude/skills` first. You don't need a new file if you already have a custom agent, because the `skills` field can be added to an existing agent's markdown file.